`/aso-audit` is a command in the AppFollow AI Toolkit plugin from the Claude marketplace. Running it produces a read-only ASO (app store optimization) audit of one app. The audit contains eight scored checks per market and up to three dated priorities. Before making the first paid call, the command states the credit cost.